A security lead at a logistics firm is asked by her developers whether they can stop approving each command their coding assistant runs. Before agreeing, she wants to know what testing stands behind letting software make those decisions.

Anthropic's August 7, 2026 article on making auto mode the default in Claude Code lays out its evidence. Auto mode uses a classifier to screen tool calls in place of permission prompts. Anthropic said it spent several months testing whether this was as safe as or safer than an average user clicking through prompts, using four approaches: internal red-teaming, third-party red-teaming and prompt-injection evaluations, a controlled study with 1,053 paid testers, and analysis of real production sessions. By Anthropic's own report, auto mode matched or outperformed manual review on every measure it tested.